**Q: I saw Yelp in the Claude marketplace. What does adding it actually get me?**

The Yelp plugin gives Claude a way to help you discover and connect with local businesses. Its listing names three groups: local service professionals, restaurants, and other nearby businesses. You can find it in the Claude marketplace at claude.com/marketplace/plugins/yelp, where an "Add to Claude" link lets you add it. The listing's one-line summary reads "Discover and connect with local services, restaurants, and nearby businesses." In practice that covers two steps: searching for a business through results powered by Yelp, and then connecting with the ones that meet your needs.